**We do best-of-five sampling with OpenAI by asking for several choices per request. Does Claude just return one and ignore the rest?**

It returns an error instead. Claude's OpenAI SDK compatibility layer, which lets OpenAI client code call the Claude API, requires `n` to be exactly 1, and a value such as `n=5` gets a 400 error. The `choices` array in a response always holds a single item. To collect five candidates, send five requests. Here `client` is an OpenAI Python client with its base URL set to `https://api.anthropic.com/v1/`:

```python
candidates = []
for _ in range(5):
    response = client.chat.completions.create(
        model="claude-opus-5-6",
        messages=[{"role": "user", "content": "Name a coffee shop."}],
    )
    candidates.append(response.choices[0].message.content)
```